A museum kiosk answers visitor questions about exhibits. Its developer loads the long instructions once at opening time, and that helps the first few visitors. After a quiet twenty minutes, though, the next visitor waits as long as if nothing had been prepared.

The cause is the cache lifetime. On the Claude Messages API, pre-warming means sending a `max_tokens: 0` request that writes a `cache_control`-marked prefix into the prompt cache, and the resulting entry is still subject to the cache TTL (time to live). The default TTL is 5 minutes, so a single startup request doesn't cover the whole day.

There are two remedies. With the default cache, schedule a new pre-warm request at least every 5 minutes to keep the entry warm. When gaps between user requests run longer, as they do at this kiosk, use the 1-hour cache duration (`"ttl": "1h"`) instead.